**Separable domains and unambiguous routing**

Clearly separable domains and unambiguous routing decisions are the conditions under which splitting work among specialist agents works best. The reason is that an orchestrator has to classify requests and delegate them, and a request sent to the wrong agent gives poor results. There is a second cost too, since more agents mean more prompts to maintain. Anthropic raises both cautions about specialization in "Building multi-agent systems: When and how to use them," published January 23, 2026.